**Someone mentioned a "batch tool" for Claude. Is that a built-in setting I switch on?**

No, it's a tool you write yourself. The batch tool pattern, taught in the Claude Academy course "Claude with Google Cloud's Vertex AI", is a special tool that accepts a list of other tool calls to execute simultaneously. You define its schema and implement the code that handles it.

It exists because Claude, although able to place several tool use blocks in one message, often sends its calls in separate responses. The course is open about the batch tool being a workaround: it essentially tricks Claude into making multiple tool calls at once by wrapping them inside a single call.